**Briefing: types to know before integrating the Claude API's Spend Limits API**

Five definitions in the beta Spend Limits API of the Claude API shape what client code has to handle.

*Periods.* `BetaSpendLimitPeriod` is the period of a spend limit, and it takes one of the strings `"daily"`, `"monthly"` or `"weekly"`.

*Automatic raises.* A `BetaSpendLimitAutoRaise` object represents an automatic raise on a per-user limit. It is set when a member's request for a higher spend limit was approved automatically. Unless the limit is set to a different amount first, Anthropic reverts it some time after `expires_at`.

*Revert outcomes.* `BetaSpendLimitAutoRaiseRevertsTo` states the effect of that revert, and it is one of two types:

- `BetaSpendLimitAutoRaiseRevertsToAmount` means that the member gets the earlier per-user amount back.
- `BetaSpendLimitAutoRaiseRevertsToInherited` means that the limit is removed, which lets an inherited limit apply again.

*Deletion results.* Deleting a limit returns a `SpendLimitDeleteResponse`. Its `type` is `"spend_limit_deleted"`, and its `spend_limit_id` names the deleted limit. A deprecated `id` field always matches `spend_limit_id`, and `spend_limit_id` is the field to use.

*A credential error.* The code `spend_limits_admin_api_writes_not_enabled` arrives with HTTP status 403. It signals that an Admin API credential cannot be used by this organization to retrieve, set or delete spend limits. The accompanying details object has the type `BetaSpendLimitsAdminAPIWritesNotEnabledErrorDetails` and contains `error_code: "spend_limits_admin_api_writes_not_enabled"`.